**Q: Hi! I'm new to MCP and curious about how servers can share skills with agents. Does the group behind this have a chat channel?**

It does. The Skills Over MCP Working Group has a Discord channel named #skills-over-mcp-wg:

```
https://discord.com/channels/1358869848138059966/1464745826629976084
```

This Working Group (the "wg" in the channel name) defines how agent skills, meaning rich, structured instructions for agent workflows, are discovered, distributed and consumed through the Model Context Protocol (MCP). It also maintains the official Skills extension, `io.modelcontextprotocol/skills`. If you would like a live conversation as well, the group holds a 60-minute Working Session every Tuesday that is open to all participants.